**Planning space and lifetime for session files on Kubernetes**

An operator of self-hosted Claude Managed Agents who turns on file copying, part of the Files API preview, has to budget pod resources, sandbox storage and time.

*Pod resources.* Kubernetes sandboxes can't copy files in and out until each sandbox pod has an additional container. It adds 0.5 CPU and 128 MiB of memory to that pod's limits, so ten sandbox pods add 5 CPU and 1,280 MiB in total. The change has a prerequisite: rebuild every sandbox image, your own included, with the scripts and `ant` version from the release's archive. If an earlier image remains, new sandbox pods can't run any session.

*Sandbox storage.* The setting `sandbox.workspace.size`, in each environment's sandbox values file, has to cover three things at once: the files attached to a session, the outputs that the agent produces, and the working directory. Sizing it for the inputs alone leaves out two of the three.

*Time.* Outputs last no longer than their session, since deleting a session deletes them. A session can also become idle while the server is still storing its outputs. Clients therefore wait for the `session.files_synced` event, which says that a turn's outputs are copied. When that wait runs out, copying may still be under way, and the client should verify that it holds every file before it deletes the session.

*Storage on the client.* Two outputs can share a file name, so name local copies by file ID. In the Python SDK, with `file` taken from the session's file list:

```python
betas = ["managed-agents-2026-04-01", "self-hosted-files-2026-12-09"]
with client.beta.files.with_streaming_response.download(
    file.id, betas=betas
) as content:
    content.stream_to_file(file.id)
```